A knitting pattern marketplace has Claude Opus 5.6 write long sweater patterns graded across many sizes. When a pattern is cut off halfway through a row, the developer asks for the rest and runs a function that finds overlapping words to merge the two pieces. The merge sometimes drops a stitch count.

Resumable Messages, a beta feature of the Claude API enabled with the `resumption-2026-10-08` header, makes that function unnecessary. A long response can pause and return a resumption token. The app sends the token back, and the API replays the block that was interrupted while Claude continues from where it stopped. Once that block completes, it arrives in `content` whole, holding the output from before the pause and everything written afterward, however many requests the turn needed. The developer can delete the merge code and store the completed block exactly as received.